An online florist's settings screen has a toggle labeled "skip reasoning" for its gift-message suggester. With Claude Sonnet 5.6 selected, flipping the toggle makes every request fail with a 400. The developer's next idea is to have the toggle remove the reasoning setting from the request altogether.

Neither route turns thinking off. On Claude Opus 5.6, Claude Sonnet 5.6 and Claude Opus 5.5, the Claude API accepts only adaptive thinking, written `thinking: {type: "adaptive"}`. The `disabled` setting returns a 400 error, as does `budget_tokens`. Leaving `thinking` out of the request avoids the error, but the result is still adaptive thinking, because that is what omission gives on Opus 5+ and Sonnet 5+.

For these three models the toggle has nothing valid to send, so the developer hides it. Requests then either pass `thinking={"type": "adaptive"}` in the Python SDK or omit the parameter.